Behind a shipping company's outbound proxy, a transcript downloader crashed on a missing field. Anthropic's Compliance API had answered 429 with the error code `transcript_read_server_busy`, and the code expected a `retry-after` header that never arrived.

This error comes from the local session messages endpoint when too many large transcripts are being read at once. It is not a limit on the organization. When `retry-after` is present, the downloader waits that many seconds and resends the request unchanged. When it is absent, the fallback is exponential backoff: 1 second first, then doubling up to 60 seconds.

The downloader should also save the `request-id` response header from each failure. If the error keeps recurring across runs, the team contacts its Anthropic representative and includes that value.